**Won't the SDK pick up my workspace from the environment?**

*I figured that exporting `ANTHROPIC_WORKSPACE_ID` in my shell was enough for the C# SDK to label my Claude API requests. I log in with an API key. Right?*

That assumption doesn't hold for API key authentication. In the Anthropic C# SDK, when you use an API key, setting `ANTHROPIC_WORKSPACE_ID` causes no header to be sent. To send the workspace id, add it yourself through `ExtraHeaders`, the `ClientOptions` property for headers that go on every request, under the name `anthropic-workspace-id`:

```csharp
using System.Collections.Generic;
using Anthropic;
using Anthropic.Core;

AnthropicClient client = new(new ClientOptions
{
    ExtraHeaders = new Dictionary<string, string> { ["anthropic-workspace-id"] = "wrkspc_..." },
});
```

Replace `wrkspc_...` with your own workspace id. Every request from this client then includes the header.